**Migration guide: moving a customer's workload onto its own Linked billing token**

An app that bills customers as its operator service account needs nothing more while every billed request starts in its own back end. Once code outside your full control calls Claude for one customer, for example in an agent's sandbox, switch that code to the customer's OAuth access token, so that a bug or leak there bills only that customer. These tokens belong to Claude Platform OAuth, which is in beta.

**Step 1: confirm what you hold.** The code exchange at link time returned the customer's tokens and a connection ID, which identifies the record tying their Claude organization to one of your user profiles. A refresh token requires Offline access on for your app and approval of `billing:attribution offline_access`. A customer who omitted `offline_access` approves again; the connection is replaced without an unlink.

**Step 2: change the Python SDK client.** Refuse to continue without a token, because an SDK handed a null token might fall back to your credential and bill you.

```python
import anthropic

if not customer_access_token:
    raise RuntimeError("No token for this customer")

client = anthropic.Anthropic(auth_token=customer_access_token)
message = client.messages.create(
    model="claude-opus-5-6",
    max_tokens=1024,
    messages=[{"role": "user", "content": "Summarize today's tickets"}],
)
```

**Step 3: change `ant` CLI invocations.** Set `ANTHROPIC_AUTH_TOKEN` to the customer's token for the command.

**Step 4: remove the API key.** Unset `ANTHROPIC_API_KEY` wherever the token is used. The `ant` CLI, and any SDK client that takes its token from `ANTHROPIC_AUTH_TOKEN`, would send the key instead, and Anthropic can then bill you.